**Field reference: Claude Managed Agents tool-use events and the confirmation that answers them**

Permission handling in Claude Managed Agents pairs an event from the session, which describes a tool call, with an event from the client, which approves or rejects it. The TypeScript SDK exposes sessions under `client.beta.sessions`.

*Incoming: the tool-use event*

Any of three event types can request a decision: `agent.tool_use`, `agent.mcp_tool_use` and `agent.custom_tool_use`. A handler that inspects only one of them leaves the other two unanswered.

| Field | Meaning |
|---|---|
| `id` | The event's own ID, typically `sevt_...` |
| `evaluated_permission` | `'ask'` means that the call is waiting for the client's decision |
| `evaluation` | Carries a `type` and a `reason_code`, both worth writing to an audit log |

Code that reads `evaluation` should branch on the `type` and `reason_code` values it knows. An unfamiliar value should be passed through without causing a failure.

*Outgoing: `user.tool_confirmation`*

| Field | Value |
|---|---|
| `type` | `'user.tool_confirmation'` |
| `tool_use_id` | The tool-use event's `id` |
| `result` | `'allow'` or `'deny'` |
| `deny_message` | Optional text, used only with `result: 'deny'` |

The name `tool_use_id` tempts developers to look for a `toolu_...` value, which is the wrong identifier. The field takes `event.id` from the event that asked.

`deny_message` is written for the model to read. Managed Agents surfaces the text back to the agent, so a rejection can carry its reason:

```ts
await client.beta.sessions.events.send(session.id, {
  events: [{
    type: 'user.tool_confirmation',
    tool_use_id: event.id,
    result: 'deny',
    deny_message: 'That branch is frozen; work on the feature branch.',
  }],
})
```